The Contact Center troubleshooting guide in the Zoom plugin for Claude, "Common Drift and Breaks", prescribes three checks when Zoom Campaign SDK methods throw. The first is to add a ready gate before method calls, so that code waits for `zoomCampaignSdk:ready` before using the SDK. The second is to validate the key, the environment and the script URL. The third is to validate CSP (Content Security Policy) and domain allow lists.